Synthesizing large bodies of evidence and drawing insight from them used to be out of reach in most cases for one global humanitarian organization, even though its staff knew such work mattered. Claude now puts it within reach at the fast pace of humanitarian work, which moves the organization toward being a learning organization instead of just aspiring to be one. The account comes from Prosper Global's Nayid Orozco, who argued that AI in this sector enables work that was previously impossible or unresourced, beyond speeding up existing tasks.